**Moving my setup from Cursor, Codex or Gemini CLI to Claude Code**

*Do I have to recreate my MCP servers and instructions by hand?*

Not if `/import` is available to you. The command `/import [codex|gemini|cursor] [--dry-run] [--yes]` brings configuration from OpenAI Codex, Google Gemini CLI, or Cursor on your machine into Claude Code. That includes instruction files, MCP servers, commands, subagents, and skills.

```
/import cursor
```

Importing from Cursor requires Claude Code v2.1.265 or later. The command is not available on Amazon Bedrock, Google Cloud's Agent Platform, Microsoft Foundry, or Claude Platform on AWS, nor through a Claude apps gateway. Turning off feature-flag fetching also makes it unavailable.